**`violation`, `categories` and `explanation` in Claude's moderation JSON**

`violation`, `categories` and `explanation` are the fields that Anthropic's definition-based moderation example requests from Claude. `violation` is a Boolean saying whether the message should be moderated, `categories` lists the violated categories, and `explanation` is to appear only when a violation exists. The prompt demands ONLY a JSON object, without markdown formatting or code fences. With `response` as the Claude API reply, the Python code selects the first text block and parses it:

```python
text_block = next(block for block in response.content if block.type == "text")
assessment = json.loads(text_block.text)
contains_violation = assessment["violation"]
```